Whose latency is under study decides which Claude Platform resource fits. A developer who wants to learn the method on someone else's example needs a sample agent to watch, and the Claude Cookbook notebook "latency optimization on the Claude API" builds a latency eval for one. A developer who wants to shorten the time their own application waits for the Claude API should open Claude Code and run the Claude API skill's command:

```
/claude-api latency-optimize
```